Priya maintains the container image for her team's coding agents. The developers want Claude to keep using the familiar GitHub command-line tool, and her first draft bakes her own personal access token into the image.

Her setup is a Claude Code self-hosted environment, which runs cloud sessions on runners inside her network and is in public beta on Team and Enterprise plans. When the runner image includes the GitHub CLI for sessions, the credential should come from the runner's wrapper script. The script mints a `GH_TOKEN` for each session, issued for the session's creator, short-lived and with the least scope the work needs.

With that token, `gh` reaches GitHub with whatever access the token grants, which is why narrow scope matters. The traffic also travels outside Anthropic-managed git, the mode that routes a session's git through Anthropic, so Priya must allow egress to `api.github.com`.